So that a stored Zoom App token disappears when the token itself expires, the server can write it to Redis with the token's own `expires_in` value as the expiry. Each user's tokens are JSON-stringified and kept under a key built from the Zoom user ID:

```javascript
await redis.set(
  `zoom:tokens:${zoomUserId}`,
  JSON.stringify(tokens),
  'EX', tokens.expires_in // Auto-expire with token
);
```

This call is the body of the `storeTokens` function in the partner-built Zoom plugin's security guide, where `redis` is a client created with the `ioredis` package.